`organization_id`, `profile`, `api_key`, `auth_token` and `base_url` are Anthropic Terraform provider arguments that aren't available on Claude Managed Agents on Amazon Bedrock. Leave all five out of a block that sets `platform = "bedrock"`. The similarly named `aws_profile` is a different argument and does work there: it names the profile whose AWS credentials sign the provider's requests.